Microsoft 365 Copilot first offered Claude in two places: Microsoft's Researcher agent and Copilot Studio. Under the September 24, 2025 announcement, enterprise customers could choose Claude Sonnet 4 and Claude Opus 4.1 alongside the model options that already existed. Anthropic said the addition gave organizations greater flexibility to select the right AI for their specific business needs.